No choice of scopes or parameters will get an approval from certain people, because they can't approve any sign-in request at all. One such group, in the beta for signing in with Claude, is people who have no memberships other than Claude Enterprise organizations, where one of those organizations has verified their email domain. An inability to approve is one of the meanings of `access_denied` on the redirect, and an app that receives it should offer another way to log in.